**Reading a built-in tool's output in the Python Agent SDK**

There is no class to import for the input or output of a built-in Claude Code tool, because the Python Agent SDK doesn't export those schemas as types. Code that inspects a result works with the key names Claude Code produces, unchanged. Some keys can be missing: one documented as `| None` with an "optional" or "present when" comment, such as the `Agent` tool's `worktreePath`, is omitted in cases where it isn't relevant. The value holding all of this output is `UserMessage.tool_use_result`.